`get_completion(messages)` is the helper function that gathers model outputs in the Claude Cookbook recipe "Building evals" (published March 3, 2024). It sends a list of messages through the Anthropic Python SDK and returns the text of the first content block in the response. A list comprehension then applies it to every item in the eval. Here `eval` is the list of test items, and `build_input_prompt` turns an item's input into messages.

```python
from anthropic import Anthropic

client = Anthropic()
MODEL_NAME = "claude-opus-4-8"

def get_completion(messages):
    response = client.messages.create(model=MODEL_NAME, max_tokens=5, messages=messages)
    return response.content[0].text

outputs = [get_completion(build_input_prompt(question["animal_statement"])) for question in eval]
```